Revocation of an App Attest app integration, the Claude Console registration of an iOS or macOS app, is the way to stop an app that is compromised or retired. It can't be undone, and it applies to all bundle IDs in the integration. Outstanding tokens are revoked, and devices lose the ability to request new ones. Claude API access returns only after the developer creates a new app integration and updates the app with the new client ID.